Before a quarterly check-in, a relationship partner wants two things: a view of the client's matters and who is connected to them, and a sense of how billing and collections are going. The Litera connector for Claude splits this across two Litera Foundation products. Foundation 365 lets her list clients, search matters, and understand relationships. Foundation Finance lets her ask about collections, billing, and other financial data. She can put both kinds of question to Claude in preparation for the meeting. Each capability requires the matching Litera Foundation product, so the matter and relationship questions depend on Foundation 365 and the billing questions depend on Foundation Finance. Her tenant administrator also decides which capabilities are enabled.